The `gateway` provider is the one provider in self-hosted Claude Managed Agents under which model replies can arrive unstreamed, and that happens only while its `streaming` setting is off. A server configured with any other provider streams its replies. So does a `gateway` server with `streaming` on. The distinction matters when only long replies fail, because streaming servers need gateway buffering turned off and non-streaming servers need longer read timeouts.